A restricted compliance configuration changes the Terraform procedure for removing a Slack channel from Claude Tag. The Claude Tag API usually refuses a removal while Claude is on, but with this configuration the removal works with Claude on, so don't change `enabled`. The first apply still sets `deletion_protection = false` on the `anthropic_beta_claude_tag_slack_channel` resource, and the second follows deletion of the resource block. The Claude Tag API is in beta and available to Claude Enterprise organizations only.